When the role Claude plays, the tone it uses, and the format of its replies need to be set for all responses in a Claude Code session, the feature that does it is the output style. A user can pick one of four ready-made options (Concise, Explanatory, Learning, or Proactive), stay with the Default style, or write a custom style containing their own instructions.